An internal dashboard at a marketing agency needs to show how many tokens each copywriting request consumed. The developer has been guessing by dividing the character count of the streamed text by a constant, and nobody trusts the figure.

No estimate is needed, because a Claude API stream reports usage itself. The `message_delta` event, which carries message-level updates, contains the usage information along with `stop_reason`. In the Anthropic TypeScript SDK, the loop over a stream from `client.messages.stream()` can pick it out by type:

```typescript
for await (const event of stream) {
  if (event.type === "message_delta") {
    console.log(event.usage.output_tokens);
  }
}
```

On the wire the field looks like `"usage":{"output_tokens":12}`. The dashboard records that number for each request, while the text itself continues to come from the `content_block_delta` events.